**With async tools, do approvals have to go in order?** Call A is waiting on a reviewer, and call B is harmless. Can B go first? Claude Managed Agents.

B can go first. In a Claude Managed Agents (beta) session with async tools, a call that you allow can start while an earlier one is still waiting, and the agent's other work can carry on in the meantime.

This affects when you reply. The `session.status_idle` event, which lists pending calls, is emitted when the session has nothing else to do, so with async tools it might never come. Act on the tool-use event itself (`agent.tool_use`, `agent.mcp_tool_use` or `agent.custom_tool_use`). When one arrives with `evaluated_permission` set to `"ask"`, send `user.tool_confirmation` with that event's ID in `tool_use_id`.